**Q: Fable 5.1 plus on-demand compaction on Microsoft Foundry. Possible?**

It depends on the hosting. Claude Fable 5.1 is listed for on-demand compaction on Microsoft Foundry (hosted on Anthropic), and so are Claude Fable 5.2, Claude Fable 5, Claude Mythos 5.2, Claude Mythos 5.1 and Claude Mythos 5. Microsoft Foundry (hosted on Azure) lists no Fable model and no Mythos model for the feature; its list has only Opus, Sonnet and Haiku models.

On-demand compaction is a beta in which your application requests a conversation summary with the `compaction` parameter on the Messages API. For Fable or Mythos on Foundry, plan on the Anthropic-hosted offering and send the `compact-2026-09-04` beta header.